For Claude Opus 4.1, whose model ID is `claude-opus-4-1-20250805`, two dates in 2026 mattered. June 5 was the day Anthropic announced its deprecation. August 5 was the day the announcement scheduled for its retirement on the Claude API. The model recommended as the migration target was Claude Opus 4.8.